**After swapping our legacy workspace key for a service account key, my Python app gets a 400 saying "This API key is not scoped to a workspace." What did I miss?**

Your new key is scoped to the organization, and deploying such a key has two parts. You did the first: replacing the old key where the integration reads it, usually the `ANTHROPIC_API_KEY` environment variable or a secrets manager entry. The second is sending the `anthropic-workspace-id` header on every Claude API request. The Python SDK can set it once per client:

```python
workspace_client = Anthropic(
    default_headers={"anthropic-workspace-id": "wrkspc_01AbCdEfGhJkLmNpQrStUvWx"},
)
```

Use your own workspace's ID, shown in the **ID** column on the Workspaces page in the Claude Console. Leave the header out of Admin API requests, which refuse it. A key scoped to one workspace can omit it.